**Wait-until-finished loop for a Claude batch in Go, with a progress line. What does it look like?**

Re-fetch the batch from the Message Batches API with `Get`, stop when its status is ended, and sleep between checks. Here `batch` is the object that `client.Messages.Batches.New` returned:

```go
for {
    batch, err = client.Messages.Batches.Get(ctx, batch.ID, anthropic.MessageBatchGetParams{})
    if err != nil {
        log.Fatal(err)
    }
    if batch.ProcessingStatus == anthropic.MessageBatchProcessingStatusEnded {
        break
    }
    fmt.Println("processing:", batch.RequestCounts.Processing)
    time.Sleep(60 * time.Second)
}
```

The exit test compares `batch.ProcessingStatus` with the Go SDK constant `anthropic.MessageBatchProcessingStatusEnded`. Your progress line comes from `batch.RequestCounts.Processing`, the count of requests in processing. Each pass assigns the fresh object to `batch`, so both fields reflect the latest call, and the 60-second sleep spaces out the checks.